`https://bedrock-mantle.{region}.api.aws/anthropic` is the base URL that sends a standard Anthropic SDK client to Claude in Amazon Bedrock. It ends at `/anthropic`, with no `/v1/messages` attached. The Bedrock bearer token goes where the API key normally would.

| Language | Client | URL option | Token option |
| --- | --- | --- | --- |
| Python | `Anthropic` | `base_url` | `api_key` |
| Ruby | `Anthropic::Client` | `base_url` | `api_key` |
| TypeScript | `Anthropic` | `baseURL` | `apiKey` |
| PHP | `Anthropic\Client` | `baseUrl` | `apiKey` |

Bearer tokens are the only authentication this setup supports; it can't sign with SigV4.